Claude for Apple Watch, Anthropic's Claude app for the Apple Watch, supports two activities named in its launch announcement. A user can start a new voice conversation with Claude, and a user can approve actions. Anthropic illustrates the app with an everyday case: asking Claude what to make for dinner while out walking.